Good `deny_reason` text tells a person what to change. In Inference hooks, a Claude Enterprise feature, the AI security server returns this text with a denial and the blocked user sees it. A message like "Remove the password from your message and try again" names the kind of content to take out. A bare scanner code such as "RULE_4471" means something only to the team that wrote the rule and leaves the user stuck. Keep it within 500 characters, where truncation occurs.